**Writing auth tests for a Compliance API wrapper. Which status should each failure case assert?**

Cover these cases:

- **No key, or a key of the wrong type** (such as a Developer API key, `sk-ant-api03-...`): generally 404, `not_found_error`, message `Not found`.
- **Those same requests against** `GET /v1/compliance/organizations/{organization_id}/settings` **or** `GET /v1/compliance/organizations/{organization_id}/security_posture`: 401 `authentication_error`.
- **An accepted key type that fails to authenticate**, meaning a Compliance Access Key (`sk-ant-api01-...`) or Console Admin API key (`sk-ant-admin01-...`): 401 Unauthorized, whichever endpoint you call.

On those two organization endpoints, a 401 therefore covers both kinds of failure. Assert on the status code and `error.type`, because message text might be reworded over time.